A paralegal at an insurance company has been asked which pieces of legal work the team has on file and how they are grouped. Her department tracks this work in Brightflag, where the data is organized around matters, and she would like to reach it from Claude. The Brightflag plugin for Claude provides tools named for legal matters:

```
search_matters
search_matter_attributes
list_matter_categories
```

Two of them are search tools, one named for matters and one for matter attributes, and the third is a listing tool named for matter categories. Matter data is one of the three kinds the plugin's listing names, alongside vendor and spend data. She finds the plugin on the Brightflag page of the Claude marketplace, where an "Add to Claude" button opens in a new tab.